**Domain (Claude Tag Add menu option)**

**Domain** is an option in the **Add** menu under **Claude's access** on a Claude Tag place's page. It lets Claude reach a host in that place without a credential. The place can be the **Slack** page, which covers every connected Slack workspace and channel, a single workspace's page, or a single channel's page, each opened from the **Channels** tab at `claude.ai/admin-settings/claude-tag`. The same menu also offers **Connector**, **Repository**, **Plugin**, and **Skill** for adding one item of those kinds.